# Glossary: thinking terms used in a Claude API migration

**Extended thinking.** The mode selected by `thinking.type` `"enabled"`. Depth comes from a fixed token budget. Claude thinks at the start of each assistant turn, and the final assistant turn must start with a thinking block.

**`budget_tokens`.** The extended thinking field that holds the fixed budget. A migration to adaptive thinking removes it.

**Adaptive thinking.** The mode selected by `thinking.type` `"adaptive"`. Claude thinks when the request calls for it, and the final assistant turn can start with any block.

**Effort.** The depth control for adaptive thinking, set as `output_config.effort`. It takes over the job that the budget did.

**Interleaved thinking.** Thinking that happens between tool calls. Under extended thinking it came with a beta and on certain models. Under adaptive thinking it is always possible.

**`interleaved-thinking-2025-05-14`.** The beta for interleaved thinking. Adaptive thinking has no use for it, and it should be deleted from the betas during migration.

**`display`.** The setting that matters when an application shows thinking text. Claude 4.7 and later models return empty thinking text until `display` is set to `"summarized"`. Check it whenever a migration also changes the model.

**Earlier thinking blocks.** Thinking from previous turns of a conversation. Claude 4.6 and later models keep these blocks in the context and bill them as input. Claude Haiku 4.5 strips them. This is the second default to check when the model changes.